# Upgrade note: what changes on the bill from Claude Opus 5 to Claude Opus 5.6

Switching a service from Claude Opus 5 to Claude Opus 5.6 lowers the standard, batch, cache read and fast mode rates. Prices below are in USD per MTok (million tokens), written as input / output.

| Rate | Claude Opus 5 | Claude Opus 5.6 |
| --- | --- | --- |
| Standard | $5 / $25 | $4 / $20 |
| Batch API | $2.50 / $12.50 | $2 / $10 |
| Prompt cache read | $0.50 (0.1x) | $0.20 (0.05x) |
| Fast mode | $10 / $50 (research preview) | $8 / $40 |

**Batch API (asynchronous bulk processing).** Opus 5.5 shares the $2 / $10 rate with Opus 5.6. Opus 4.8, 4.7, 4.6 and 4.5 share $2.50 / $12.50 with Opus 5. Opus 4.1, retired except on Bedrock and Claude Models on Google Cloud (Google managed), is listed at $7.50 / $37.50, as is Opus 4, retired except on that Google managed offering.

**Cache reads.** A cache read, or hit, retrieves previously stored prompt content. Its price drops more than the base price does because the multiplier itself halves. Opus 5.6, Opus 5.5, Sonnet 5.6 and Sonnet 5.5 use 0.05x of base input, which is $0.10 on those two Sonnet models. Apart from these four and the Fable and Mythos 5.1 and 5.2 models, Claude models use 0.1x.

**Fast mode.** This premium option produces up to 2.5x more output tokens per second. Opus 5.5 is also $8 / $40, and Fable 5.2 and Mythos 5.2 are $16 / $80. A request with more than 200k input tokens pays the same rates.

**On Google Cloud.** The $8 / $40 fast mode rate for Opus 5.6 holds on Claude Models on Google Cloud (Anthropic managed). On the Google managed offering, Google Cloud decides the fast mode price.